The Claude Academy course "AI capabilities and limitations" teaches that its four AI properties (Next Token Prediction, Knowledge, Working Memory and Steerability) collide in real tasks, which rarely test one at a time. A long contract review strains working memory while reaching past the model's knowledge. A vague creative brief tests steerability at the point where next-token prediction wants to fill in something plausible. These collisions are covered in "Putting it all together and next steps", the course's last three lessons.